**Where a key goes in a request, and which hosts it is for**

Two questions apply whenever you store an environment variable credential in a vault for Claude Managed Agents (beta). First, where may the key be placed? Anthropic recommends request headers only, chosen with `injection_location` (`injectionLocation` in Java and PHP, `InjectionLocation` in C# and Go). Second, which hosts is the key meant for? Name just those hosts under `limited` networking, through the credential's own `networking` setting (`Networking` in C# and Go). This credential type is unavailable with self-hosted sandboxes.